Active LSEG data entitlements, that is, current rights to LSEG's data, are part of how one Claude marketplace plugin defines its intended users. The listing describes them as "analysts, portfolio managers, traders, and strategists with active LSEG data entitlements." The product aimed at this group is the LSEG plugin, which gives direct access to LSEG's market data and analytics from within Claude.